**As an Enterprise Frontier Safeguards platform on Amazon Bedrock, how do I keep tenants apart? Can they all share one project?**

No, end customers on Enterprise Frontier Safeguards (EFS) can't share a project. Each end customer, meaning a customer to whom you serve Claude, is isolated in their own Bedrock project inside your AWS account. You link that project to a user profile held in your Anthropic organization, and the profile is what identifies that end customer to Anthropic. With customers A and B, you would have two Bedrock projects and two user profiles, paired one to one. Because of that pairing, Anthropic can isolate an issue with customer A from customer B and everyone else you serve.